A disabled switch next to a Claude product, together with a note to contact Anthropic, means that the product is not available. An owner of a Claude for Government organization sees this in the organization setup wizard and cannot turn that switch on there; the note names Anthropic as the party to reach. The display belongs to the wizard's **Products** step.